**Q: During setup of Claude for Manufacturing, will it ask me to upload documents for data it can already pull from NetSuite?**

It isn't supposed to. In the plugin's `onboarding` skill, which sets the plugin up for a plant, bulk document intake is Step 2, and it runs only after Step 1 has established which connectors are live. The skill tells Claude to name the exact documents it wants, in groups, and to tag any line that a live connector already covers, for example `(skip — NetSuite is connected)`. You can skip the step entirely, or come back later and re-run it by saying something like "here's more." The document list, the routing table and the way each kind of file is mined live in `reference/document-intake.md`.